**New to this: on Claude Models on Google Cloud (Anthropic managed), who on my team can start or remove sessions, and who can only look at them?**

That depends on which predefined Google Cloud IAM role each person holds on the project. People with `roles/claude.user` (Claude User) or `roles/claude.admin` (Claude Admin) have all six session permissions. Four of them make changes: `sessions.create` for `POST /v1/sessions`, `sessions.update`, `sessions.archive`, and `sessions.delete` for `DELETE /v1/sessions/{session_id}`.

Someone with `roles/claude.viewer` (Claude Viewer) gets only the two read-only ones: `sessions.list` for `GET /v1/sessions`, and `sessions.get` for reading a particular session. If a Viewer tries to create, update, archive or delete a session, Google Cloud rejects the call with an HTTP 403 error.